**If idle cleanup is off, are my workspace files safe during a restore?**

*I'm restoring a database backup of self-hosted Claude Managed Agents. I disabled idle cleanup beforehand, so I assume nothing in `/workspace` gets removed when I bring the sandboxes back up. Right?*

No, that assumption will cost you files. Starting the sandboxes during a restore permanently deletes the `/workspace` files of every session that was created since the backup, and having idle cleanup turned off does not prevent it.

Treat the sandbox start as the deadline for saving anything. Before you run it, copy the `/workspace` contents that you want into one `.tar` file per affected session, and confirm with `tar -tf` that each archive lists the files you expect. Only then start the sandboxes.